**Does the Treblle plugin for Claude let Claude change anything in my Treblle account, or can it only look?**

It can only look. The Treblle plugin, which is listed in the Claude plugin marketplace, is described as giving read-only access to your Treblle data. The listing names seven kinds of data that the access covers: your APIs, requests, endpoints, customers, incidents, specifications, and governance reports. Read-only means that those records can be viewed through the plugin, while creating, editing or deleting them in Treblle falls outside the access it offers. An incident or a governance report, for example, can be read through the plugin but not rewritten by it.